Some members of an organization may belong to none of the RBAC (role-based access control) Groups in `rbac_group_order`. While the organization's Claude Code managed settings are in `rbac_groups` mode, those members receive the default Claude Code managed settings. A GET request to the Claude API retrieves these defaults:

```
GET /v1/organizations/claude_code/managed_settings/rbac_group_default
```

The beta operation is named Get RBAC Group Default Claude Code Managed Settings.